**Q: I know 40,000 characters is the cap for a subdirectory CLAUDE.md in Claude Code. Is it the same with a 1M context window?**

No, the per-file limit for instruction files that load on demand depends on your session's context window and, at 1M, on the model:

| Context window | Model | Limit per file |
| :- | :- | :- |
| 200K | Not model-specific | 40,000 characters |
| 1M | Claude Opus 4.6, Claude Sonnet 4.6 | 200,000 characters |
| 1M | Later models | 150,000 characters |

Later models get the smaller 1M figure, so a 180,000-character file fits on Claude Opus 4.6 but not on a later model. For a file over the limit, Claude receives just the beginning. Claude Code didn't apply this limit to on-demand files before v2.1.309.